The testing-strategies.md reference in Anthropic's command-development skill (plugin-dev plugin, claude-plugins-official repository) divides the testing of Claude Code slash commands into numbered levels. Level 1 is syntax and structure validation. Level 2 is frontmatter field validation, which concerns the fields in the YAML block at the top of a command file. Level 3 is manual command invocation, and Level 4 is argument testing. Further levels follow these first four.